A long-serving editor suspects that her company's generated voice guidelines lean on an old slide deck. She wants to see which documents were used, how old they are and how much they were trusted.

The guideline template in Tribe AI's Brand Voice plugin for Claude Cowork includes a table headed "Appendix: Sources" for this record:

```markdown
| # | Source | Platform | Type | Date | Key Sections Used | Confidence |
|---|---|---|---|---|---|---|
| 1 | [title] | [platform] | [AUTHORITATIVE/OPERATIONAL/etc.] | [date] | [sections] | [H/M/L] |
```

Each numbered row gives a source's title, the platform it came from, and its type, such as AUTHORITATIVE or OPERATIONAL. The row then records the date, the key sections that were used, and a confidence rating of High, Medium or Low. To check on the deck, she finds its row and reads the date and confidence columns.